# Code review: a migration to Claude Opus 4.8 made with /claude-api migrate

These comments cover a pull request on a Python Messages API service whose interface shows Claude's reasoning to users. The author ran `/claude-api migrate`, a subcommand of the `claude-api` skill in Claude Code, with Claude Opus 4.8 as the target.

**Sampling parameters are gone.** The diff deletes `temperature`, `top_p` and `top_k`. This is expected: the skill removes all three as a breaking parameter change for Claude Opus 4.8 and Claude Opus 4.7.

**The thinking setting has a new shape.**

```text
before: thinking: {type: "enabled", budget_tokens: N}
after:  thinking: {type: "adaptive"}
```

The conversion from a token budget to adaptive thinking is another breaking change that the migration handles.

**`thinking.display: "summarized"` was added.** Keep it. The migration treats this as a silent default on Claude Opus 4.8 and Claude Opus 4.7, and it opts back into thinking summarization when reasoning is surfaced to users, as it is in this interface.

**The prefill was replaced.** The old request supplied the opening of the assistant message itself, a pattern called prefill. Where applicable, the skill converts such patterns to structured outputs.

**The call left the beta namespace.**

```text
before: client.beta.messages.create()
after:  client.messages.create()
```

This comes with beta header cleanup, in which the skill strips the headers that the target model doesn't require. Examples of headers it removes are `effort-2025-11-24`, `fine-grained-tool-streaming-2025-05-14` and `interleaved-thinking-2025-05-14`.